**Q: When beta and non-beta Claude types share a C# file, which namespace should be aliased, and what does a bare `MessageCreateParams` mean afterwards?**

Give the alias to the non-beta namespace and import the beta one normally:

```csharp
using Anthropic.Models.Beta.Messages;
using NonBeta = Anthropic.Models.Messages;
```

From then on, an unqualified `MessageCreateParams` resolves to the beta class, the one for `client.Beta.Messages.*`. The regular class, used with `client.Messages.*`, is written `NonBeta.MessageCreateParams`, and other non-beta types take the same qualifier. This arrangement avoids CS0104, the ambiguity error that the Anthropic C# SDK's unprefixed names (as of 13.1.0) cause when both namespaces are imported directly. Add the alias line only if the file really needs non-beta types.